**Q: Short version, please: a customer on our platform drops Enterprise Frontier Safeguards but wants zero data retention. What do I touch?**

Routing, and nothing on the profile. Send the customer's Claude API requests through the workspace for zero data retention (ZDR) traffic, unless the rules for stopping ZDR apply to them. Each request should go on carrying the customer's user profile ID. Leave the eligibility mark on the user profile as it is, because the mark used for Enterprise Frontier Safeguards (EFS) also covers ZDR. Two checks come before the reroute. Review how to serve customers without EFS, since requests can be refused once an approval ends, and ask the customer first if they hold their own bucket.